An independent bookseller who saves reviews and essays in Reader would like a copy of those documents outside it, and she wants a way to find out how that job is going. The Readwise plugin for Claude has two tools for exports. reader_export_documents exports Reader documents. reader_get_export_documents_status checks the status of an export. Starting the export and asking about its progress are therefore handled by separate tools, and both names end up mattering to her: the first does the exporting and the second reports on it. Like the plugin's other tools for Reader documents, both begin with the reader_ prefix, and both appear in the Readwise plugin's tool list in the Claude marketplace.